Building empathy into AI models was a cause argued inside Google and Facebook by a researcher collaborating with their affective computing teams. He has described himself as an early advocate for the idea within those organizations. The researcher, Alan Cowen, did this work before founding Hume AI, as Anthropic's case study of that company recounts.